**Adjusting or skipping profile read access when installing srt on Windows**

Thirty minutes is the default time allowed for making a Windows profile's tool directories readable, set by `profileGrantTimeoutMs`. More directories can be opened with `profileInclude` (the repeatable `--profile-include <path>`), and extra paths kept closed with `profileExclude`. Progress lines go to `onProfileGrantProgress`, and `onProfileGrantStart` gets a single line from `windowsProfileGrantNotice()` saying what will become readable. To go without the grant, leaving only `filesystem.allowRead` paths readable in the profile while sessions run normally, pass `skipProfileGrant: true` or use:

```
windows-install --skip-profile-grant
```

These options belong to `installWindowsSandboxAsync()` in the alpha Windows support of Anthropic Sandbox Runtime (srt).